**I signed in to AWS inside Claude Desktop, so I assumed my Code sessions over SSH would reuse that login. My Linux server has no browser either. What am I missing?**

The remote host needs its own AWS profile. With in-app AWS sign-in in Claude Desktop on 3P (the IAM Identity Center sign-in configured through the `inferenceBedrockSso*` keys), a Code session over SSH to a Linux or macOS host signs in with an AWS profile on that host. The profile must use the configured SSO account, `inferenceBedrockSsoAccountId`, and the configured role, `inferenceBedrockSsoRoleName`.

Each user creates that profile on the host by running:

```
aws configure sso --use-device-code
```

This command needs no browser on the host, so it works on your server.